Keywords outside JSON Schema are mostly refused by Claude structured outputs, with a 400 error that names the offending keyword. OpenAPI's `nullable` is one example and a custom `x-order` is another. Such keywords can come from Pydantic's `json_schema_extra`, Zod's `.meta()`, ArkType's `.configure()`, or an MCP server's schema that you send as a strict tool (a tool with `strict: true`). Some rules and limits differ on Claude 5.5 and earlier models.